Sometimes a program that serves context to an AI application needs input from the person using that application. The Model Context Protocol (MCP) lets a server elicit such input from the user. Although the server is the party asking, the data layer, which is the inner layer of MCP that defines message structure and semantics, files this ability under client features.